**Q: Reviewing a PR that sprinkles `cache_control` around our Claude API requests but leaves the template as is. The author says marker placement is what makes caching work. Should I approve?**

Ask about content order first, because it matters more than the markers. Prompt caching is a prefix match: a byte that differs invalidates every breakpoint at or after it. If the template renders volatile content ahead of stable content, no number of `cache_control` markers will fix that. If the ordering is right, most caching works for free.

For the review, follow the rendered order (`tools`, `system`, `messages`) and confirm that unchanging content comes first, then per-session, then per-turn, with per-request values removed or placed at the very end. Once that holds, the markers belong at the boundaries between those groups.